**The filename my hook received isn't the one the user uploaded. Why?**

*A very long name ending in `_v2.xlsx` came through shortened, and my suffix check missed it.*

Two things can alter it. In a file frame, which Inference hooks file checks (beta, for Claude Enterprise organizations with **Check files** on) send for covered uploads, `file.file_name` is a string holding either the caller's name for the file or a replacement set by the upload route. A long name can also be cut. The extension usually survives the cut, though that isn't guaranteed, and the characters right before it are the ones you shouldn't depend on. A rule looking for `_v2` in that position is therefore unreliable.